# Decision guide: the Security posture entry shows `attestation` as `null`

In the daily check that compares stored Activity Feed activities with the Claude Compliance API's Security posture endpoint, a `null` attestation can be harmless or can need review. The newest stored attestation activity for the control decides which. Below, a setting activity means one whose `action` is `attested`, `changed`, or `renewed`.

**No activity, or `cleared`.** The verdict is Match, unless `status` is `failed` with a `null` `current_value`.

**`lapsed`.** With `accepted_risk`, `completed`, or `control_failed`, a `null` attestation is a Match.

**Setting activity with `completed`.** Check three things: the activity's `created_at` is later than your first run for the organization, this is the first run comparing it, and `status` is `failed` with a `current_value`. If all hold, the Security posture page may show a failing check as Passed, so flag it for review with no wait. Otherwise the verdict is Expected, since the response never shows such an attestation, provided `status` is not `not_attested` and is not `failed` with a `null` `current_value`.

**Setting activity with `control_failed`.** Expected when `status` is `failed`, is any status the automatic check gives, or is `not_attested` from the end date (`review_date`, in UTC) on. Act once when `status` leaves `failed` from that date on.

**Setting activity with `accepted_risk`.** Expected when `status` is `passed`, `matches_profile`, or `exceeds_baseline`. Store a placeholder, a stand-in record kept apart from your stored activities.

**Setting activity that fits no earlier row of the decision table.** The attestation was most likely cleared. This is a Look into: store a placeholder and flag it for review once.

Any combination that fits no row at all is also a Look into, flagged for review once.